Each time a translator uploads a manuscript, a subtitle-and-translation agency's app should start a fresh review by Claude. The developer is deciding what happens at install time and what happens per upload.

In Claude Managed Agents, an agent (model, prompt, tools) is a persistent resource, not a per-run parameter. Its lifecycle is create once, run many, update in place. During setup she calls the SDK's `agents.create()` a single time and stores the agent ID in config, an environment variable or a database. Every upload then calls `sessions.create()` with `agent` referencing that ID. In the Python SDK's beta namespace:

```python
import os

session = client.beta.sessions.create(
    agent=os.environ["AGENT_ID"],
    environment_id=os.environ["ENVIRONMENT_ID"],
)
```

The environment is the template for the container where tools execute. When the review instructions change, she updates the existing agent, which is versioned, and keeps using the same stored ID.